**I keep getting a 404 from `/v1/organizations/connectors/{connector_id}` even though the ID is correct. Did the endpoint get taken down?**

Check your headers first. Get Connector is part of the Claude API's beta Connectors API for Claude Enterprise organizations, and every request must carry this header:

```
anthropic-beta: ce-connectors-2026-09-16
```

When the header is missing, the response is `404`, exactly as if the endpoint did not exist, so the status code won't tell you that you forgot a beta header. If the header is present and you still see `404`, consider the other causes: the organization removed the connector, or `organization_id` names an organization your key can't read.